**What the Datarails FinanceOS connector links to Claude**

The Datarails FinanceOS connector connects Claude to a company's consolidated financial data. Its marketplace listing names four kinds of data: actuals, budgets, forecasts and business metrics. Users put their questions to Claude in plain language. According to the listing, the answers they get back are "grounded in your live finance tables", meaning the company's own finance tables in Datarails.